**Helping Claude understand each argument of a tool**

Knowing that `ids` is an array of numbers or that `primary_id` is a string does not explain what those arguments do. For Claude on Amazon Bedrock to understand exactly what each argument of a tool function is for and how to use it, the developer writes detailed explanatory text for every property in the JSON schema. No other step in creating the schema matters more. The text goes in each property's `description` key, replacing the placeholder shown here.

```json
{
  "description": "..."
}
```